The owner of a small landscaping company has no HR staff and little idea how his crew feels about their jobs, and he wonders what a lender would do with such feedback. Bulbul Gupta, CEO and President of the community lender Pacific Community Ventures (PCV), described PCV's aim to Anthropic in June 2026. PCV wants to complement what small business owners lack access to and give them a feedback loop, with their consent and their workers' consent. Once it knows what is working and what is not, PCV seeks to shape the ecosystem that shows up for small business owners: capital providers, technical assistance providers, policy makers and other funders. Gupta called this an "amplifier effect," meant to shape that ecosystem with research-driven insights.